A librarian is cataloguing online learning resources and needs a one-line description for a repository from Anthropic. She cannot tell whether it is a code library, a reference manual or a class.

It is a class. Anthropic's Prompt Engineering Interactive Tutorial, hosted on GitHub as `anthropics/prompt-eng-interactive-tutorial`, calls itself a course. Its README says it is intended to provide "a comprehensive step-by-step understanding of how to engineer optimal prompts within Claude." A prompt is the text a person gives the model, and the course offers many chances to practice writing and troubleshooting prompts across 9 chapters with exercises and an appendix.

Her catalogue entry can read "step-by-step course on engineering prompts for Claude." It should also carry the README's warning: the tutorial is no longer maintained, was written for retired models, and will be archived on or after December 21, 2026.